A chat that began on an earlier model with an MCP connector server called `localhost:8080` needs more repair than a new chat does when it continues on Claude Opus 5.6, which rejects that name. Updating `mcp_servers` and `tools` covers only part of the job. The history you resend must be renamed as well, and because that is an edit to earlier turns, dropping the failing blocks might be necessary. The place to rename is the `server_name` field of every `mcp_tool_use` block, called `serverName` in Java and PHP and `ServerName` in C# and Go.